**Q: When I filter Claude skill usage by person, can I pass their email? And does the skill name's capitalization have to match exactly?**

Use the id rather than an email. In a `filter[]` entry on `GET /v1/organizations/analytics/skills` (Claude API, Claude Enterprise plan, `read:analytics` scope), `user_id` takes a tagged user id, meaning the `user_...` form emitted in responses. Capitalization doesn't matter for `skill_name`, which matches case-insensitively.

You can also filter by how a skill is shared. The `share_status` dimension accepts `organization`, `private` or `public`:

```http
GET /v1/organizations/analytics/skills?date=2026-03-10&filter[]=share_status:organization
```

All three filters use the same `dimension:value` form, and filters on different dimensions combine with AND.